**Specification for a dashboard tile: Edit acceptance by actor (Python)**

*Purpose.* An executive dashboard on development velocity needs one tile showing how often people accept Claude Code's Edit proposals. Such dashboards are a common use of the Claude Code Analytics API, along with tracking individual and team productivity over time and exporting metrics to compare Claude Code with tools such as Copilot and Cursor.

*Row label.* Each record has an `actor`, whose type follows from how the person authenticated. OAuth sign-in, the most common case, yields `user_actor` with `email_address`. API key authentication yields `api_actor` with `api_key_name`. The tile must handle both.

*Value.* The rate for a tool type is `accepted / (accepted + rejected)`. An actor can have several records for one day, so counts are summed before dividing.

```python
from collections import defaultdict

def edit_rates(records):
    totals = defaultdict(lambda: [0, 0])
    for record in records:
        actor = record["actor"]
        if actor["type"] == "user_actor":
            label = actor["email_address"]
        else:
            label = actor["api_key_name"]
        edit = record["tool_actions"]["edit_tool"]
        totals[label][0] += edit["accepted"]
        totals[label][1] += edit["rejected"]
    return {label: a / (a + r) for label, (a, r) in totals.items() if a + r}
```

*Acceptance test.* A single record whose `edit_tool` shows 45 accepted and 5 rejected must produce 0.9, displayed as 90 percent. The same formula applies separately to `multi_edit_tool`, `write_tool` and `notebook_edit_tool`.

*Footnote on the tile.* When the tile shows the current day, it states that the latest hour is not counted. Activity typically arrives within 1 hour after it ends, and responses include only data older than 1 hour, which keeps paginated results consistent.